Finding the personal keys tied to a departing member means matching a user ID against the organization's API keys. In Claude Admin API responses, a personal key shows `{"type": "user_actor", "user_id": "user_..."}` as the identity it acts as. Service account keys show `{"type": "service_account_actor", "service_account_id": "svac_..."}` in the same place, and workspace keys show `null`. That identity is stored in each key's `principal` field.